Why does Claude Opus 4.5 or Claude Haiku 4.5 return no thinking, and then fail when adaptive thinking is requested? In the Messages API these two models have thinking off by default, keep it off for `{"type": "disabled"}`, and answer `{"type": "adaptive"}` with a 400 error. They support only extended thinking, the mode that works against a token budget. Turn it on by setting the `thinking` type to `"enabled"` and supplying `budget_tokens`, which that type requires.